**An afternoon in two Slack channels, explained through Claude Tag settings**

This timeline follows #backend and #backend-fix, a code channel (one started from another channel, its parent). Both store the `reply_mode` `{"type": "mention_only"}`, labeled **Only when @-mentioned** in claude.ai. Settings are changed through the Claude Tag API, which is in beta and limited to Claude Enterprise organizations.

**13:05.** Lena posts in #backend with no mention, and Claude stays silent.

**13:10.** She @-mentions Claude, which answers in a thread. Her unmentioned follow-up there also gets a reply, since Claude can respond in a thread that it's already part of.

**13:40.** Omar writes in #backend-fix with no mention, and Claude replies. In a code channel, `mention_only` covers a person's messages too. The session uses #backend's environment and includes its instructions, the only two things a parent contributes, and only while it is public and in the same workspace. Inherited reads report them with the source type `slack_parent_channel`.

**14:30.** An admin changes the workspace's `guest_policy`. No session ends at once, but one in a channel that inherits the policy can end on its next message. The same change on a channel, even through Set Up Slack Channel, could have ended that channel's sessions in the background, without the response waiting.

**15:15.** The team weighs other modes for #backend. `automatic` reads the channel and replies when helpful, though Claude can stop reading a quiet or busy channel on its own. `always_awake` removes that stopping, where available. `thread`, where available, starts a session in a thread under each new top-level message from a workspace member, though some messages don't start one.